**Q: I'm new to this. A colleague told me that hooking Everlaw up to Claude lets you pull insights about a case straight from your documents. Is that right?**

Your colleague's description matches Everlaw's listing in the Claude marketplace. According to that listing, connecting Everlaw to Claude combines Everlaw's AI and analytics with your Claude-based workflows. The listing names three activities that the connection supports: searching, analyzing and pulling case insights. It says these happen "in seconds—right from your documents." The speed described there is the listing's own claim about the Everlaw integration.